**Q: Company policy: no beta features in production. Can I still update Claude's instructions late in a long session and keep my cache hits?**

Yes, on supported models. Leave the top-level system prompt alone, since editing it invalidates the system and messages caches, and append a system message inside `messages`, after the cached prefix:

```json
{"role": "system", "content": "From here on, answer in bullet points."}
```

The Claude API needs no beta header for this form. It is available on Claude Opus 4.8, Opus 5, Opus 5.5 and Opus 5.6; Claude Fable 5, 5.1 and 5.2; Claude Mythos 5, 5.1 and 5.2; Claude Sonnet 5.5 and 5.6; and Claude Haiku 5.5. Related forms for tool changes and effort changes do require beta headers.